**Which of these work as a custom Skill name on the Claude API: `tax-2025`, `tax prep`, `anthropic-tax`?**

Only `tax-2025`. The `name` field in the YAML frontmatter of `SKILL.md` allows lowercase letters, numbers, and hyphens, and nothing else, so the space in `tax prep` rules it out. Uppercase letters and underscores fail for the same reason.

`anthropic-tax` uses legal characters but includes a reserved word. Both `anthropic` and `claude` are reserved and can't be used in the name.

Two further limits apply: the name can be at most 64 characters long, and it can't contain XML tags.